**Q: After creating a Managed Agents agent, what comes back? Mainly I want its ID, and some way to tell whether it has been changed since.**

A successful Create Agent call (`POST /v1/agents`, in the Claude API's Managed Agents beta, sent with `anthropic-beta: managed-agents-2026-04-01`) returns status 200 and an agent object. An excerpt of a sample response:

```json
{
  "id": "agent_011CZkYpogX7uDKUyvBTophP",
  "archived_at": null,
  "created_at": "2026-03-15T10:00:00Z",
  "type": "agent",
  "updated_at": "2026-03-15T10:00:00Z",
  "version": 1
}
```

Read the identifier from `id`. For changes, look at `version`: it starts at 1 and increments when the agent is modified. The object also has `"type": "agent"`, the `created_at` and `updated_at` timestamps, and `archived_at`, which is `null` in this sample.